**Q: PDF page cap on a Claude API request: per file or per request?**

Per request. The Claude Cookbook recipe on charts, graphs and slide decks, published March 3, 2024, stated that a single request to Claude could include only 100 pages in total, counted across all the documents provided. Under that figure, two 60-page decks sent together would add up to 120 pages and exceed the cap, even though each file alone is under 100.

Treat the number as tied to that recipe, because it also said the intention was to increase the limit over time.